Brewers at a craft brewery want to ask Claude questions about their fermentation tank's operating guide. Their Java app has uploaded the PDF successfully and holds the result in a variable, but the developer cannot see how to make a message point at that upload.

The link is a document block. With the Claude Files API in the Java SDK, `client.files().upload(...)` returns a `FileMetadata` object, and its `id()` identifies the file. Passing that ID to `.fileSource(...)` on a `DocumentBlockParam` builder produces a block that references the file from a message.

```java
FileMetadata meta = client.files().upload(
    FileUploadParams.builder()
        .file(Paths.get("/path/to/doc.pdf"))
        .build());

DocumentBlockParam doc = DocumentBlockParam.builder()
    .fileSource(meta.id())
    .build();
```

`DocumentBlockParam` is imported from `com.anthropic.models.messages`. A message that references an expired file fails. The Files API is out of beta, and using it without a beta header needs Java SDK 2.56.0 or later.